**Can I point the retry at whichever Claude model is cheapest for me, since I have a refusal token?**

Not freely. After an `available_on_other_model` refusal on a request with Resumable Messages (beta on the Claude API, header `resumption-2026-10-08`), `model` has to be one that a fallback credit retry allows. The retry also leaves the `fallbacks` field out.

Edits to other fields follow the fallback credit rules too. Apart from `resumption`, you can change the fields that a fallback credit retry can change. The list of fields that must match for fallback credit marks those in two rows: "Can change" and "Can be removed, not added". A field in the second row can be dropped from the retry, but you can't introduce it if the refused request didn't have it.